**Our team writes most workflow steps in JavaScript and would happily skip curl and jq. Can we still get GitHub's identity token for Workload Identity Federation with the Claude API?**

Yes. The `actions/github-script` action offers the same capability as the curl approach through `core.getIDToken(audience)`. Pass the audience, await the result, and save the token to a file:

```yaml
- name: Fetch GitHub OIDC token
  uses: actions/github-script@v8
  with:
    script: |
      const fs = require('fs');
      const token = await core.getIDToken('https://api.anthropic.com');
      fs.writeFileSync('/tmp/gha-jwt', token);
```

After this step, `/tmp/gha-jwt` holds the signed JSON Web Token that Workload Identity Federation exchanges for a short-lived Anthropic access token. The workflow or job needs the `id-token: write` permission either way, since GitHub issues identity tokens only to jobs that request them.